Services at a ticketing company are written in several languages, and each team wants to gauge how much input a stronger consulting model will receive before their agents run.

They use the advisor tool, a Claude API beta (header `advisor-tool-2026-03-01`) that lets an executor model consult a higher-intelligence advisor model. Token counting reports only the executor's first-iteration input, so a rough advisor estimate needs a separate count of the same messages with `model` set to the advisor model, such as `claude-opus-5-6`. The call is spelled differently in each SDK:

```text
Python      client.beta.messages.count_tokens()
TypeScript  client.beta.messages.countTokens()
Go          client.Beta.Messages.CountTokens()
C#          client.Beta.Messages.CountTokens()
Java        client.beta().messages().countTokens()
PHP         $client->beta->messages->countTokens()
Rust        client.beta().messages().count_tokens()
CLI         ant beta:messages count-tokens
HTTP        POST /v1/messages/count_tokens
```

Go and C# share one form. Java and Rust both chain methods but differ in casing, with `countTokens()` in Java and `count_tokens()` in Rust.